**Q: For the slow F1 task in StockPilot, my understanding is that the suggested fix removes tools instead of adding new ones. Correct?**

Correct. Cycle 2 of the StockPilot workshop starts by running F1, the daily low-stock sweep, which is slow and takes 5 or more minutes. To diagnose it, you ask Claude Code to "Count tool calls in the F1 transcript by name". The suggested decision is to drop the data-dump tools, so that the agent uses Bash over the CSV files in its Claude Managed Agents sandbox. Once you have redeployed the starter agent, verify by running the same task again:

```bash
uv run evals --agent starter --task F1
```